Swapping one import seemed to cure a `TypeError` in a marathon training-log analyzer. The developer had handed an `httpx` client to the Anthropic Python SDK, then replaced it with a bare `httpx2.Client`. A reviewer asks whether that is the best fix.

The error came from a firm rule. The SDK sends requests with `httpx2`, an API-compatible fork of `httpx`, so `http_client` must be an `httpx2` client, and one from the separate `httpx` package raises a `TypeError`. A raw `httpx2.Client` satisfies that rule, yet the recommended class is `DefaultHttpxClient`, which preserves the SDK's default configuration, such as timeouts and connection limits:

```python
from anthropic import Anthropic, DefaultHttpxClient

client = Anthropic(
    http_client=DefaultHttpxClient(
        proxy="http://my.test.proxy.example.com",
    ),
)
```

For async code, `DefaultAsyncHttpxClient` is likewise preferred over a raw `httpx2.AsyncClient`.